While Claude was busy rewriting a report generator in a Claude Code cloud session, Beatriz, an analyst, fired off a follow-up and spotted at once that she had named the wrong spreadsheet column. Her instinct was to send a second message saying to ignore the first.

There is a cleaner way, provided she is quick. A message sent while Claude is working waits in a queue until Claude reads it. Clicking the ✕ on the queued message takes it back, and the text reappears in the message box. From there Beatriz can fix the column name and resend, or send something entirely different.

The option has a time limit set by Claude's progress. Once Claude has read the message, it remains in the conversation, and Beatriz would have to send her correction as a follow-up.